**Worked example: counting tokens and sending a PDF with the Claude API in C#**

A developer is building a summarizer on `claude-opus-5-6` with Anthropic's C# SDK. Two pieces are needed: a way to measure input size and a way to put a PDF into a message.

Measuring comes first. `client.Messages.CountTokens` takes a `MessageCountTokensParams` and returns a `MessageTokensCount`, whose `InputTokens` value is read into a `long`.

```csharp
MessageTokensCount result = await client.Messages.CountTokens(new MessageCountTokensParams {
    Model = "claude-opus-5-6",
    Messages = [new UserMessageParam { Content = "Hello" }],
});
long tokens = result.InputTokens;
```

Next is the document. A file travels in a `DocumentBlockParam`, and its `Source` property holds a `DocumentBlockParamSource`. That union has five variants: `Base64PdfSource`, `UrlPdfSource`, `PlainTextSource`, `ContentBlockSource` and `FileDocumentSource`. This developer already holds the PDF as a base64 string, so `Base64PdfSource` is the match.

```csharp
var message = new UserMessageParam {
    Content = new List<ContentBlockParam> {
        new DocumentBlockParam { Source = new Base64PdfSource { Data = base64String } },
        new TextBlockParam { Text = "Summarize this PDF" },
    },
};
```

Only `Data` is assigned by hand. The class sets `MediaType = "application/pdf"` and `Type = "base64"` on its own. The user turn carries two content blocks in one `List<ContentBlockParam>`: the document, followed by the text instruction.